**With matter workspaces turned on, where does a stakeholder summary get saved, and can it pull from my other matters?**

Once matter workspaces are enabled in the commercial-legal plugin of Anthropic's claude-for-legal repository, the stakeholder-summary skill tells Claude to load the active matter's `matter.md` file for matter-specific context and overrides. Outputs go to that matter's folder:

```
~/.claude/plugins/config/claude-for-legal/commercial-legal/matters/<matter-slug>/
```

Reading across matters is off limits unless you allow it. The skill instructs Claude never to read another matter's files unless the `Cross-matter context` setting is `on`. These steps apply only when `Enabled` under `## Matter workspaces` in the practice-level CLAUDE.md is switched on; in-house users have it at `✗` by default.